Diego is building a Windows display for a conference hall and wants meeting text passed from his Zoom handling code to his own drawing code, without mixing the two together.

The example class `ClosedCaptionControllerEventListener`, from the Windows captions guide in the Zoom plugin (a partner-built Claude plugin in Anthropic's knowledge-work-plugins repository), shows a way to do it. Its constructor takes two optional callbacks, `onTranscription` and `onCaption`. Both have the same underlying type and default to `nullptr`:

```cpp
using TranscriptionCallback = std::function<void(const std::wstring&, unsigned int)>;
using CaptionCallback = std::function<void(const std::wstring&, unsigned int)>;

ClosedCaptionControllerEventListener(
    TranscriptionCallback onTranscription = nullptr,
    CaptionCallback onCaption = nullptr
);
```

Diego can pass functions that take a wide string and an unsigned integer, or leave the arguments out. The class also declares a private helper, `std::string wstringToUtf8(const std::wstring& wstr)`, which converts a wide string to a `std::string`. The example uses it before printing a received caption to the console.